**Did admins have to set up the Agent SDK credit for their users?**

*I administer our Claude Enterprise account. Was there a step I was supposed to take for the Agent SDK credit rollout, such as claiming it for everyone?*

Team and Enterprise admins had no immediate action to take. Eligible users were to receive an email before June 15, 2026 with details and instructions for claiming the credit. The monthly Agent SDK credit, which pays for Claude Agent SDK usage and the non-interactive `claude -p` command in Claude Code, is per-user, and each eligible person claims their own once through their Claude account. If a colleague asks about it, check eligibility first: members on Standard seats of seat-based Enterprise plans can't claim the credit.